**Our Claude Opus 4.8 bill is too high, but our prompts are huge. Don't the cheaper Claude models have much smaller windows?**

Two cheaper models match its limits. Claude Sonnet 5.6 and Claude Haiku 5.5 each offer a 1M-token context window and 128K max output on the synchronous Messages API, the same as Claude Opus 4.8.

| Model | Input / output per million tokens | Default effort (Claude API) | Thinking |
| :-- | :-- | :-- | :-- |
| Claude Opus 4.8 | $5 / $25 | `high` | Adaptive |
| Claude Sonnet 5.6 | $2 / $10 | `medium` | Adaptive (always on) |
| Claude Haiku 5.5 | From $0.10 / $0.50 | `medium` | Adaptive |

Claude Haiku 5.5's figures are starting prices. With adaptive thinking the model chooses how much to think, steered by effort, and both cheaper models start from `medium` rather than `high`.